# Handover memo: our non-AWS encryption keys

To the incoming platform administrator,

You are inheriting two customer-managed encryption keys (CMEK) that Anthropic uses for our Claude workspaces, one in Azure Key Vault and one in Google Cloud KMS. Here is what to look at when either fails its check.

First, know that there is only one check. Clicking **Verify** in the Claude Console, clicking **Add** on claude.ai, and making the Admin API's validate call all run it. In the Claude Console a failure reads **Connection failed**. The causes depend on which cloud holds the key, so start from the provider.

**Azure Key Vault**

- Just assigned Anthropic's role? The assignment can take a few minutes to come into effect. Wait before changing anything, then run the check again.
- An unsupported key type fails, and so does an AES key under 256 bits. The remedy is a new key of a supported type, added in place of the rejected one.
- The vault's network rules can shut Anthropic out. Compare them with the vault settings Anthropic needs.

**Google Cloud KMS**

- The key's primary version has to be enabled. A disabled or destroyed version fails the check.
- Domain restricted sharing is an organization policy that blocks the grant to Anthropic's service account. The check keeps failing until someone adds an exception to that policy.

Also confirm the marker that names our Anthropic organization: an organization tag on the Azure key's current version, and an organization label on the Google Cloud key.